**Q: Is there a Claude Code shortcut for moving my Claude API code to the 2026-10-21 API version?**

Yes. Claude Code 2.1.307, released October 21, 2026, added an `api-version` option to its `/claude-api` skill. Type it in a Claude Code session:

```
/claude-api api-version
```

Its job is to move code that calls the Claude API to API version `2026-10-21`. Keep the two numbers apart: `2026-10-21` is the Claude API version that your code ends up on, while 2.1.307 is the Claude Code release that introduced the command. If you aren't sure your installation is recent enough, run `claude --version` and look for 2.1.307 or later.